**Q: Is connecting Find Your Great to Claude all-or-nothing? I assume Claude sees my whole record once I approve it.**

It isn't all-or-nothing. The Find Your Great connector divides the data that Claude can read into six scopes, which are categories of your work record, and you choose which of them to grant on the consent screen. The six scopes are Work Activity, Career Signals, Patterns, Plans & Goals, Impact Updates and Team. Someone who wants Claude to answer questions about projects and meetings could grant Work Activity, for example, and leave Career Signals, which holds evaluations and scores, ungranted. Whichever scopes you pick, the access is read-only.